A climbing gym's agent writes descriptions for newly set routes, one session per wall. Months later the developer lists the sessions and finds every one still there, full transcript included. He wonders whether an expiry setting was missed.

Sessions in Claude Managed Agents (beta) are stateful resources, and their transcripts persist until you delete them. Cleanup is the gym's job: copy the events it wants to keep into its own logs, then delete the sessions it no longer needs.

Managed Agents is also not eligible for zero data retention (ZDR). The single exception is self-hosted Managed Agents under Legacy ZDR. Simply choosing between a cloud and a self-hosted sandbox doesn't change how long session history is kept, so moving the route-description agent to the gym's own machines wouldn't replace the deletion step.